**Briefing for organization admins: Claude Code artifacts**

*What they are.* A Claude Code artifact is a shareable web page that captures the work of a Claude Code session. The page is interactive, is built from the session's full context, and updates while the session works.

*Who had the feature at announcement.* As of June 18, 2026, artifacts were in beta for organizations on the Team and Enterprise account types. Users reached the feature from the Claude Code CLI (the command-line interface) and from the desktop app. The pages themselves open in any browser.

*The default visibility.* Each artifact starts out private to its author. This default applies to every artifact.

*The admin controls.* Anthropic described four, which fall into three areas:

1. **Access.** Admins manage it in two ways, with an organization toggle and with role-based scoping.
2. **Retention.** Admins set the retention policies for artifacts.
3. **Visibility.** Admins get visibility into artifacts through the Compliance API.

*How the default and the controls fit together.* Author-only privacy is the starting state of an individual page. The toggle, the role-based scoping, the retention policies and the Compliance API are the tools that Anthropic lists for admins who oversee artifacts in their organization.